**Field type for a beta batch?** *Claude Java SDK. My service class has `private MessageBatch current;` and the job now uses `client.beta().messages().batches()`.*

Declare it as `BetaMessageBatch`:

```java
private BetaMessageBatch current;
```

`MessageBatch` is the batch object's class on the ordinary path, `client.messages().batches()`. On the beta path, which a Message Batch takes when it needs a beta feature, the result classes gain a `Beta` prefix, so the counterpart is `BetaMessageBatch`. Update any method parameters and return types that carry the batch object as well. Don't extend the prefix to the params classes: `BatchCreateParams` and `BatchResultsParams` keep their names and are imported from `com.anthropic.models.beta.messages.batches` for the beta client.